`handle_truncated_response` is a Python helper that labels incomplete Claude Messages API output. It extracts the first text block, then checks whether `stop_reason` is `max_tokens` or `model_context_window_exceeded`. For either value it appends a matching note after a blank line. Every other stop reason returns the text as it is. Requests with Resumable Messages (beta) enabled follow that feature's steps instead of this sample.

```python
def handle_truncated_response(response):
    text = next((block.text for block in response.content if block.type == "text"), "")
    if response.stop_reason in ["max_tokens", "model_context_window_exceeded"]:
        if response.stop_reason == "max_tokens":
            note = "[Response truncated due to max_tokens limit]"
        else:
            note = "[Response truncated due to context window limit]"
        return f"{text}\n\n{note}"
    return text
```